**The `delivery` field on remote session messages**

`delivery` is a field on each entry returned by the Claude Compliance API endpoint `GET /v1/compliance/apps/sessions/remote/{claude_remote_session_id}/messages`. It describes a message that the session received outside its own turns. The value is either null or one of four objects, told apart by `type`:

- `poll_event` (PollEvent)
- `session_notice` (SessionNotice)
- `queued_notification` (QueuedNotification)
- `unknown`, for a message delivered in a way this version of the API does not describe yet

More types may be added, and a client should treat a `type` it does not recognize as `unknown`.